**I manage a team and I've picked plenty of courses that turned out to be wrong for the job. What does the "Path Finder" part of Learn with Coursera actually check?**

Path Finder is the third and final step of Learn with Coursera, a plugin in the Claude plugin marketplace. It does three things: it reviews course curricula, it validates fit for the user's role, and it recommends a concrete next step. The recommendation comes with ratings, key topics, and a reason the course fits that user's specific situation. Path Finder runs after the plugin has diagnosed the user's needs and delivered matching content from Coursera's catalog, a process that requires the Coursera connector to be enabled.